Before recommending an add-on to his agency's writers, an operations manager wants a complete inventory of what it exposes, so that he can record every item in the team's internal handbook. The add-on in question is the AirOps plugin in the Claude marketplace, whose listing describes access to workspaces, Brand Kits and AEO analytics.

The listing names twelve tools, in this order:

```
list_workspaces
list_brand_kits
get_brand_kit
list_brand_kit_competitors
list_personas
list_topics
list_aeo_prompts
get_prompt_answers
query_analytics
list_pages
get_page_details
get_page_prompts
```

Seven of the twelve names begin with `list_`, four begin with `get_`, and one, `query_analytics`, begins with `query_`. The manager can copy these twelve identifiers into the handbook as the full set of tools shown on the AirOps listing on claude.com.